**Questions and answers about Deepcalc, a Claude plugin for spreadsheets**

*What kind of material does the Deepcalc plugin work with?*
Spreadsheets, specifically spreadsheets in Deepcalc. The plugin shares its name with the place where those spreadsheets are handled.

*Is it limited to looking at a spreadsheet?*
No. The plugin's marketplace listing names three verbs: read, check and change. Editing is part of the stated purpose alongside the two activities that only examine a spreadsheet.

*What happens to an edit once it is made?*
The listing puts it this way: "every change waits on a branch for the person." A branch, as the word is commonly used in software, is a line of work held apart from the main copy. If the plugin were used to alter a figure in a Deepcalc spreadsheet, that alteration would, by the listing's account, wait on a branch for the person.

*Are some edits exempt from waiting?*
The listing's wording is "every change", which names no exception.

*Who built the plugin?*
The maker credit on the listing reads "Made by system operator".

*Does Anthropic's name appear on it?*
Yes, in a label. Deepcalc is marked "Anthropic verified" in the Claude marketplace, where its page is `https://claude.com/marketplace/plugins/deepcalc`. The maker credit remains with system operator.